Prompt iteration for a Claude Opus 4.8 code-review harness is validated with evals. Take a subset of your evals or test cases, revise the review prompt, and rerun it against that subset to see whether recall or F1 score has gone up. Recall reflects how many real bugs are reported, and F1 score combines recall with precision. A gain in those numbers confirms that the new wording helped.